A father organizing a birthday party on his phone does not want a long list of forty products. He wants to see the shape of the party quickly, swap the cake stand if he dislikes it, and buy only when he is ready.

The `planning-goals` skill of the shopping agent in Anthropic's anthropics/commerce-agents repository is written toward that outcome. Its stated aim is a plan the customer can take in at a glance, change one piece of, and act on when they choose. To get there, it tells Claude to settle the steps first and then attach the items to them, so each product has a place in the structure. The instructions come in four parts that follow the work: Frame it, Fill it, Show it and Change it.